**Q: I'm a first-year grad student and my PubMed sessions wander everywhere. Does the scientific-problem-selection skill in Anthropic's bio-research plugin give any structure for searching?**

It does. Skill 9, the meta-framework that runs the full problem selection workflow, sets out a search strategy in five parts. You start broad, with an overview of the field. You then get specific and search for your exact approach. The third part is to look adjacent, at related systems and methods. The fourth is to find benchmarks, which answers the question of what counts as state of the art. The last is to identify the competition by asking who else is doing this work. The skill is published in the knowledge-work-plugins GitHub repository.